# Reply to a colleague: "Can I reuse your fallback code on Vertex AI?"

Hi Priya,

The snippet you copied can't move over as it stands. It relies on server-side refusal fallback, a Claude API beta in which the API hands a request declined by `claude-fable-5-2` to another model during the same call:

```python
response = client.beta.messages.create(
    model="claude-fable-5-2",
    max_tokens=16000,
    betas=["server-side-fallback-2026-07-01"],
    fallbacks=[{"model": "claude-opus-4-8"}],
    messages=[{"role": "user", "content": "..."}],
)
```

Vertex AI doesn't offer the `fallbacks` parameter, and neither do Amazon Bedrock or Microsoft Foundry. Claude Platform on AWS belongs on your list as well, since Anthropic's docs don't name it as supporting the parameter. On all four, drop `fallbacks` and register `BetaRefusalFallbackMiddleware` on your Python SDK client, which performs the fallback on the client side.

You also asked whether trying a different date in the beta string would unlock it. It won't, and I'd avoid experimenting on our Claude API service too. Just two values exist there, `server-side-fallback-2026-06-01` and `server-side-fallback-2026-07-01`. Put anything else after `server-side-fallback-` and the request comes back as a 400.

One more point, about the handler that follows that call in my code. I still test for a refusal even though fallbacks are on:

```python
if response.stop_reason == "refusal":
    print("Every model in the chain declined")
```

That check isn't left over from older code. `claude-opus-4-8` is free to decline the same request, and when the last response reports `refusal`, nothing rescued it: the entire chain said no.

Marco